**Q: Is the request ID in the anthropics/healthcare prior-auth skill just the member ID plus a timestamp?**

Yes, those are its two parts. The Prior Authorization Review Skill generates the request ID in Step 1 of its Intake & Assessment subskill, where the prior authorization request information is collected. It joins the member ID and a timestamp with an underscore:

```
request_id = f"{member_id}_{timestamp}"
```

The skill's own example is `1EG4TE5MK72_20251207_143022`. In that string, `1EG4TE5MK72` is the skill's sample member ID and the remainder, `20251207_143022`, is the timestamp.